The data engineers on Goran Martin's team run Claude Code sessions whose requests reach hundreds of thousands of tokens, the small units of text that a model reads and writes. Goran wants a measured figure for how much sooner replies begin when only the new part of a conversation is sent each turn.

Anthropic gave one in its changelog entry of November 2, 2026. With message threads in Claude Code, requests with 500K to 1M tokens saw median time to first token drop by about 35%. Time to first token is the wait before the first piece of a response arrives.

When Goran quotes the number, he should keep its limits: it is Anthropic's figure, it is a median, and it describes Claude Code requests in that size range. Message threads are in public beta and are on by default for most Claude Code users.